Anthropic's tool search measurement shows what carrying unused tool definitions costs, and its scope ends there. It ran a 20-issue triage job on Claude Sonnet 5 with up to 502 tools, either all loaded or with the added ones marked `defer_loading`. The agent's own two tools were always loaded, and every tool call went to one of them. No run called a tool from the added catalog, and none called the tool search tool.